Assessments have three dedicated entries in the tool list of the Collibra plugin on the Claude marketplace, named with the verbs create, edit and get. An AI assistant connected to an enterprise data intelligence platform through Collibra's MCP server finds them under the names `create_assessment`, `edit_assessment` and `get_assessment`.